**`/list-agents`: subagents, teammates and local sessions**

`/list-agents` in Claude Code prints a row for each session Claude can reach. Among those rows are subagents, which are agents running inside the current session, and teammates, meaning the members of this session's own agent team. Your other local sessions are listed too: Claude Code sessions running on the same machine, background sessions included. A local session appears only when it binds an inbox socket.